# Design Note: Prompt Caching in a Message Batches Pipeline

**Context.** Our pipeline asks Claude many questions about the same long reference text. The answers are not urgent, so the requests go through the Message Batches API, which processes Messages API requests asynchronously. All requests share that text as context, which makes prompt caching relevant.

**Decision 1: use the 1-hour cache duration.** Batches can take longer than 5 minutes to process. Most complete within 1 hour, and the outer bound is 24 hours, after which an unfinished batch expires. For batches with shared context, the 1-hour cache duration is worth considering because it gives better cache hit rates, and we are adopting it for that reason.

**Decision 2: no pre-warming request in the batch.** An early draft added a request with `max_tokens: 0`, the cache pre-warming setting, to write the cache entry before the real questions ran. The Message Batches API returns a validation error for it: each batched request needs `max_tokens` of at least `1`. The reasoning is that an ephemeral entry written during batch processing would probably have expired by the time the follow-up request ran.

**Decision 3: keep the richer request features.** Batching accepts nearly anything that the Messages API accepts. Our system messages, multi-turn conversations and extended thinking carry over, and so would vision. Tool use is supported too, including every server tool: web search, web fetch, code execution, MCP connectors, advisor, and tool search. Most beta features work in a batch, among them Resumable Messages (beta), which continues a long response in a later request.